`createSdkMcpServer` is the TypeScript Claude Agent SDK function that wraps custom tools in an SDK MCP server so the agent can use them. It appears under `mcpServers`:

```typescript
mcpServers: {
  weather: createSdkMcpServer({ name: "weather", version: "1.0", tools: [getWeather] })
}
```

Python does the same under `mcp_servers` with `create_sdk_mcp_server("weather", "1.0", tools=[get_weather])`. Claude Managed Agents (beta) has no need for this wrapper around a custom tool. You declare the tool on the agent as `{"type": "custom", ...}`.